**`Executors.newVirtualThreadPerTaskExecutor()` as a completion executor**

`Executors.newVirtualThreadPerTaskExecutor()` is a fitting value for `completionExecutor` when callbacks on async Claude API calls block. `completionExecutor` is a client builder method in the latest version of the Anthropic Java SDK, and it replaces the default executor that runs those callbacks.

```java
AnthropicClientAsync client = AnthropicOkHttpClientAsync.builder()
    .fromEnv()
    .completionExecutor(Executors.newVirtualThreadPerTaskExecutor())
    .build();
```

Virtual threads need Java 21 or later. Earlier Java versions should pass `Executors.newCachedThreadPool()` instead.